**Worked Example: Sorting Four Requests by Use of Moody's Credit MCP**

Suppose that a credit team has added Moody's Credit MCP to Claude from its Claude marketplace listing, and four requests arrive. The exercise is to match each request to one of the uses that the listing describes.

**Request 1.** A colleague wants a quick read on an entity's credit health before a discussion about structuring credit. This request belongs under relationship management, which the listing defines as quickly evaluating credit health to support informed engagement and credit structuring.

**Request 2.** An adviser asks how an issuer's details line up against ratings methodologies and against its peers. Ratings advisory is the match, since that use aligns issuer details with ratings methodologies and peer benchmarks.

**Request 3.** An analyst needs to weigh the relative value of an investment against its risk. The relevant use is investment research, where Moody's Credit MCP provides data-driven assessments for evaluating relative value and risk.

**Request 4.** A strategist wants a view of broader market conditions. Market analysis covers this request, because it consists of analyzing sector trends and credit risk signals to assess those conditions.

The four requests account for four of the six listed uses. The two that did not come up are credit analysis, which assesses creditworthiness and compares risk across issuers and instruments, and risk management, which monitors credit risk through forward-looking measures and scenario analysis.